**Q: Do I have to pick one particular Claude model to call tools on a remote MCP server, and which clouds let me do it?**

No special model is needed. The MCP connector, the feature that connects Messages API requests to remote Model Context Protocol (MCP) servers with no MCP client of your own, supports all models. Its status is beta on every one of them, so plan on sending a beta header such as `mcp-client-2026-11-21` whichever model you choose. Through the Messages API, four platforms offer it: the Claude API, Claude Platform on AWS, Claude Models on Google Cloud (Anthropic managed), and Microsoft Foundry. The beta label and the all-models support are the same on each of them.